**`total_tool_uses`, `duration_ms`, `is_built_in`, and `is_async` for Claude Code subagents**

Four attributes of the Claude Code OpenTelemetry event `claude_code.subagent_completed` describe how a subagent ran:

* `total_tool_uses`: the number of tool calls across the whole run, excluding `SubagentHandback`
* `duration_ms`: run time in milliseconds
* `is_built_in`: whether the subagent is a built-in agent type
* `is_async`: whether the subagent ran in the background

Claude Code logs the event when the subagent finishes and returns its result.